**Tool search and the prompt cache**

The tool search tool in the Claude API lets Claude discover tools from a large library, and it does so in a way that preserves the prompt cache. When a tool is discovered, its schema is appended to the request. The schema is not swapped in for existing definitions. Because discovery adds to the request rather than replacing part of it, the cached prompt stays intact.